Roughly every four months, the length of a task that an AI agent can reliably finish by itself had been doubling, according to Anthropic. The company cited that rate to illustrate increasing agent autonomy, one of its two reasons why letting an agent use a single person's access permissions fails in shared channels. The claim appeared in Anthropic's post explaining agent identity, the access model that gives Claude its own accounts in Claude Tag.